**Getting a standard-speed retry from the SDK refusal fallback middleware**

A fast mode request to the Claude API is refused, and you want the SDK middleware to retry on another model at standard speed. The way to get there is a retry that carries no `speed` field at all. Writing `"standard"` on the entry is not the value to use in client-side fallback. Give every entry a `null` speed instead, such as `{ model, speed: null }` in TypeScript, and the middleware strips the field.